**Q: I'm new to the TRES Finance plugin. If I've understood it, clicking Plug or Auto-fill on the Reconciliation Gaps dashboard just puts some text on my clipboard, and I still have to paste it somewhere. Is that correct?**

Yes. In the dashboard produced by the tres-recon-gaps skill, part of the TRES Finance plugin for Claude Code, clicking either action button copies a prompt to the clipboard. The button briefly shows "✓ Copied", and a toast (a notification at the bottom-right of the page) appears with this message:

> Prompt copied — paste it in the Claude chat to resolve this gap.

Those two signals confirm the copy only. The gap gets resolved once you paste the prompt into the Claude chat.